**We're on consumption-based billing for Claude Enterprise, so seats don't matter for our Cowork rollout, right? I was going to sync the whole company over SCIM.**

Seats still matter. Even on consumption-based billing, the seat count gates provisioning, so part of planning a Claude Cowork rollout on Claude Enterprise is confirming that your seat allocation covers every person you intend to provision through SCIM. The risk is easy to miss because the failure is quiet: when SCIM tries to provision more users than the organization has seats, provisioning fails silently and shows no error. Compare your headcount for the sync against your seat allocation before you start, since nothing will alert you afterward.